**Starting a skipped MCP server from a marketplace plugin in Claude Code**

To get an MCP server running after Claude Code reports `Bundled MCP server "<name>" was not started: it needs configuration`, give it the settings it lacks. Saving them closes the `/plugin` panel and triggers a plugin reload, and the server comes up when the reload has applied. For a plugin installed from a marketplace (a catalog of plugins), enter the values by typing `/plugin` in a session, picking the plugin under **Installed**, and choosing **Configure**.